**`always_ask` compared with a separate approval tool**

`always_ask` protects a risky action best when it is set on the tool that carries the action out. In a Claude Managed Agents (beta) session with async tools, where the agent calls tools from scripts, a separate custom tool that asks a person for approval is weaker, because the agent's other work keeps running while that tool waits. If you don't use `always_ask`, the other option is to check the approval in your own code that performs the action.